**Q: I'm new to plugins, so maybe this is obvious, but what does Claude use to look through a PDF's contents when I have Nutrient PDF Editor added?**

Nutrient PDF Editor, a plugin in the Claude marketplace, gives Claude five tools for searching and reading a PDF:

- `search_exact_text`
- `read_document_information`
- `read_page_info`
- `get_page_image`
- `read_text`

One of the five, `search_exact_text`, is for searching. Two return information, `read_document_information` about the document and `read_page_info` about pages. Of the last two, `get_page_image` gets an image of a page and `read_text` reads text. These five belong to a set of 16 tools, and the rest handle opening and closing documents, the view state, annotations and forms.